**Worked example: a domain dispute over a mark registered in a different class**

Suppose a lawyer runs `/ip-legal:cease-desist --send`, the drafting mode of the cease-desist skill in the ip-legal plugin from Anthropic's claude-for-legal repository. In this hypothetical US matter, the client's mark is registered in one class, and another business uses it in a domain name to sell goods in a different class.

The heading would follow the skill's template, short and free of privileged strategy:

```
Re: Unauthorized use of [MARK] (US Reg. No. [•])
```

An opening paragraph would then identify the sender, the right, the registration and the fact of the letter.

To describe the conduct, the skill directs Claude toward dates, URLs, registration numbers and samples. Adjectives in their place would, in the skill's view, signal thin facts.

The class mismatch has to be stated openly. Claiming that the registration covers both classes would make the letter overbroad, which the skill treats as evidence of bad faith that can support §43(a)(1)(B) or Rule 11 exposure.

Because a domain is involved, Anti-Cybersquatting (15 U.S.C. §1125(d)) is the US hook to watch. The skill's other US hooks are §43(a) for unregistered marks and §504(c) for pre-registration timing. Had the matter been outside the US, the draft would flag the forum and note a possible need for foreign associate review.

If the lawyer has supplied no authority and no research tool has returned one, the citation stays a placeholder:

```
[CITE: Lanham Act §32, 15 U.S.C. §1114]
```

Every citation also gets an origin tag, `[Westlaw]`, `[user provided]`, `[model knowledge — verify]` or `[web search — verify]`, which Claude is told never to strip.